The go/no-go reference in the grant-rfp-writer skill of Anthropic's Small Business plugin advises bidders to count backwards from the submission deadline when judging whether it can be met. The count should include signature routing, a partner's letter of support, and an audit copy that someone has to find. The reference sums up the reason in one line: "A three-week window is not three weeks of writing time."